The content and metadata endpoints of the Compliance API for Claude Enterprise come in four pairs, each tied to where an ID came from:

* Download file content and Get file metadata take an ID from a message's `files` or a `project_file` attachment.
* Download a Claude-generated file and Get generated-file metadata accept every ID in `generated_files`.
* Download artifact content and Get artifact metadata take a `version_id` from `artifacts`.
* Get project document content (plain text) and Get project document metadata take a `project_doc` attachment's ID.